**Common misunderstandings about AI Fluency**

These questions come from learners approaching the lesson "Why do we need AI Fluency?" in Claude Academy's course "AI Fluency: Framework & Foundations". The lesson presents its material through a video on what fluency with AI means and why it is important.

*Is AI Fluency just a set of practical skills?*
Practical skills are one part of it. The course describes fluency as also developing knowledge, insights and values, all of which help a person deal with AI systems.

*If I get good results quickly, am I fluent?*
Good and quick results cover two of the course's four aims, being effective and being efficient. The other two are being ethical and being safe, and the course lists all four together as the way a fluent person interacts with AI.

*Is Agency simply Automation with a longer list of tasks?*
No. Automation, in the course's vocabulary, is the AI finishing specific tasks from a person's instructions. Agency goes beyond assigning tasks: the person establishes the AI's knowledge and its patterns of behavior so that it can work independently for them. Setting up what the AI knows and how it acts is the distinguishing step.

*How many ways of engaging with AI does the lesson cover?*
It covers three. Besides Automation and Agency there is Augmentation, and a learner finishing the lesson should be able to tell the three apart.